The minutes-calculation guide of the partner-built Zoom plugin for Claude, found in anthropics/knowledge-work-plugins, lists "Account for time zones" among its practices for accurate tracking of Zoom usage minutes. Its instruction is to store all times in UTC, Coordinated Universal Time. The practice sits alongside the guide's advice on webhooks, reconnections and duplicate participants, and it concerns developers who calculate Video SDK or Meeting SDK usage for billing.